Two whole-tree reads and one narrower read usually fill Claude Code's changes pane in a repository that has commits. Untracked files come from a `git ls-files`, and the per-file rows come from a `git diff --numstat`, which supplies the totals at the same time. For the hunks, the blocks of changed lines, a further `git diff` usually runs, restricted to the paths of the files on show. This is the usual cost of one fetch by the diff mod, the plugin that provides `/diff`.